**Worked example: following a config edit through code execution response blocks**

A developer adds the code execution tool to a Claude API request and asks for debug mode to be switched off in `config.json`. Adding the tool grants two sub-tools automatically. `bash_code_execution` handles shell commands, and `text_editor_code_execution` views, creates, and edits files, which includes writing code. This trace uses the second.

The first block is a `server_tool_use` named `text_editor_code_execution` with the input `{"command": "view", "path": "config.json"}`. A `text_editor_code_execution_tool_result` follows, linked by a matching `tool_use_id`, with this content:

```json
{
  "type": "text_editor_code_execution_view_result",
  "file_type": "text",
  "content": "{\n  \"setting\": \"value\",\n  \"debug\": true\n}",
  "num_lines": 4,
  "start_line": 1,
  "total_lines": 4
}
```

Next comes the edit. A `str_replace` command takes a path, the old string, and the new string:

```json
{
  "command": "str_replace",
  "path": "config.json",
  "old_str": "\"debug\": true",
  "new_str": "\"debug\": false"
}
```

Its result reports line positions and counts, plus the change in diff format:

```json
{
  "type": "text_editor_code_execution_str_replace_result",
  "old_start": 3,
  "old_lines": 1,
  "new_start": 3,
  "new_lines": 1,
  "lines": ["-  \"debug\": true", "+  \"debug\": false"]
}
```

Had the task involved writing a new file, the input would use the `create` command with `path` and `file_text`, for example `{"command": "create", "path": "new_file.txt", "file_text": "Hello, World!"}`. The result type would be `text_editor_code_execution_create_result`, whose `is_file_update` field tells whether the file already existed. For a brand-new file it is `false`.